**How do I choose between the MCP connector and turning the server into custom tools?** *First week with Claude Managed Agents, and both seem to reach an MCP server.*

Ask who can reach the server. With the MCP connector, Anthropic opens the connection, so the server needs an HTTP endpoint that Anthropic can get to, either directly or through an MCP tunnel. With wrapping, you declare the server's tools on the agent as custom tools (tools your own code runs), and your self-hosted worker becomes the MCP client.

Pick wrapping when only your network can reach the server, because nothing outside has to connect in. Anthropic still receives the tool definitions, each call's input and each result. Claude Managed Agents is in beta on the Claude API and Claude Platform on AWS.